A solar installer's back-office agent on the Claude API assembles project proposals through dozens of tool calls, writing a sentence or two before each. A new engineer proposes adding "write nothing between tool calls" to every agent the company runs, as a standard speedup.

That instruction is a candidate to test, and it shouldn't be a blanket default. It applies only where nobody reads the text between tool calls, which rules out the company's customer-facing agent if homeowners watch its notes. Even for the unattended proposal agent it can cost quality, since commentary can help keep the model on track on long tasks.

The engineer tries it on that one agent and compares seconds and quality on the eval. On models that write progress updates (listed in the Thinking documentation), those notes come back as thinking blocks, so the target model's migration notes come first.